A live cricket-commentary assistant inserts the current score at the very top of its system prompt on every Claude API request, and its cache reads have collapsed. Prompt caching matches on a prefix, and the score sits above the breakpoint, the `cache_control` marker that ends the cached portion. Dynamic content above a breakpoint is a cache-breaker, so the score belongs below it.

Two other content-level breakers deserve a check in a conversation that lasts a whole match. Every context-editing pass breaks the cache, so each pass has a cost. A thinking block that the API drops also breaks it: the messages cache changes from that block onward.

After the fix, a warmed-up loop should show `cache_read_input_tokens` dominating `input_tokens`, with `cache_creation_input_tokens` near one turn's worth.